**Why a computer use agent should summarize rarely**

Summarizing a conversation invalidates the prompt cache each time, by design, which is why Anthropic warns against doing it every few turns. Day-to-day token growth in a Claude computer use agent is better handled by batch-pruning screenshots, leaving summarization for the occasional moment when the remainder of the window must be freed with earlier context intact. "Best practices for computer and browser use with Claude" (May 13, 2026) treats these two techniques, the cache-aware rolling buffer and compaction, as complements.